A researcher keeps project notes in a memory store with many nested folders. She wants an overview of what sits directly under `/projects/`, but her listing returns every file at every level. She is using `anthropic_beta_bedrock_memories`, the Anthropic Terraform provider's data source for listing memories.

The cause is the `depth` argument, which sets how far below `path_prefix` (the path filter) the listing goes. Its default is `0`, and `0` lists every memory below the prefix. Passing `1` lists only the direct children, and deeper memories are then grouped into items of type `memory_prefix`.

```hcl
data "anthropic_beta_bedrock_memories" "overview" {
  memory_store_id = "memstore_..."
  path_prefix     = "/projects/"
  depth           = 1
}
```

With this setting, a memory such as `/projects/foo/notes.md` is folded into a `memory_prefix` item.